**Does it matter when I set up the OpenTelemetry tracer provider for the Anthropic C# SDK?**

*My service makes a Claude API call during startup, and I was planning to build the tracer provider later, once the rest of my configuration has loaded. Is that fine?*

Not if you want that startup call traced. With the Anthropic C# SDK, the tracer provider (the OpenTelemetry object that receives the SDK's spans) must be registered before the first call that should be traced. Move its construction ahead of the startup call:

```csharp
using var tracerProvider = Sdk.CreateTracerProviderBuilder()
    .AddSource("com.anthropic.sdk.csharp*")
    .AddConsoleExporter()
    .Build();

AnthropicClient client = new();

// parameters is your Messages request.
var message = await client.Messages.Create(parameters);
```

Here the provider already exists when `Messages.Create` runs. This version prints each span to the console.